# How to turn on optional Claude Desktop features in Claude for Government

Design, Slides, export and import, and inline visualizations all start off. A tenant administrator or organization owner can enable them on the admin portal's **Config** page, where the sidebar lists settings by category and values can be set at tenant and organization level unless noted otherwise.

**1. Check versions first.** A Claude Desktop version older than a setting's minimum ignores that setting. Design, Slides, and export and import need 6.6395.0 or later. Inline visualizations need 19.9903.0 or later.

**2. Open Product availability** and pick the features you want.

- **Artifact types > Design** (beta) lets members ask Claude for a mockup, poster, or web page and edit it with Claude. **Artifact types > Slides** (beta) does the same for slide decks. If you later turn one off, members cannot start new work of that type, and their existing designs or decks are not deleted.
- **Export and import between computers** lets members save their Claude Desktop data to a zip file and import it on a different computer. That zip file isn't encrypted. To enable it, go to **Settings > Config > Product availability**, expand the setting, turn on its switch, and click **Save changes**.
- **Inline visualizations** lets Claude draw interactive charts, diagrams, and question forms in replies without asking first.

**3. Review network access for visualizations.** The drawings run on the member's computer and can include links. By default they have no network access. The most they can reach is cdnjs, jsDelivr, unpkg, esm.sh, and Google Fonts, and each one only when **Allowed network hosts** allows it.